**Comparison: Four Ways Claude Reaches Other Tools**

Connectors are what allow Claude to work with tools such as a user's apps and databases. The Claude apps offer several kinds of connection, which differ in where they work and what they reach.

| Kind of connection | Where it works | What it reaches |
|---|---|---|
| Web-based connectors | Web, desktop, and mobile | Services like Google Drive and Slack |
| Device-specific app connections | Mobile | Apps like Maps and iMessage |
| Desktop extensions | Claude desktop app | Local file systems, browsers, and native applications |
| Claude in Chrome | Claude desktop app | The user's browser |

Web-based connectors have the widest reach across devices, because they work wherever Claude is being used. Desktop extensions are locally installed, and they are the desktop app's means of connecting Claude with local tools and files. They are among the things the desktop app offers, together with an app that is always accessible from the dock and quick entry, which gives instant access to Claude from anywhere in the system.

Claude in Chrome is included as a connector and is ready to use when the user enables it. Once it is turned on in a conversation, and any conversation will do, Claude can navigate, click, and fill forms in the browser from the desktop app. The user can start such a task without switching windows.